Do not build on a plugin merely because it holds the name you wanted. After you resend a failed Create a plugin request to Claude Platform's Plugins API and get a `409` name conflict, the plugin may turn out to be someone else's, or older than your first attempt, or the response may lack a `details.plugin_id` to look up. None of these lets you continue with it. Handle the conflict by the general error guidance for `plugin_name_taken`.